**Files API (preview), self-hosted Claude Managed Agents**

With the Files API, a client of a self-hosted Claude Managed Agents server uploads an image or a document a single time and then refers to it by ID in any message, which shows the file to the agent. The feature is in preview on self-hosted servers. It also starts switched off and remains so until the operator supplies a file store. A file store can be a bucket, or a directory when the servers run on one host.